A team moving a research-report generator to a current Claude model found a cheap configuration that passed their eval within two tries. The product owner then asks how much better the reports could be if cost were no concern, and nobody has an answer.

A cost-focused walk over model × effort cells never runs the expensive corner, by construction. A migration that passes early leaves the quality ceiling unmeasured.

The remedy is a quality probe: one reference cell run outside the cost walk. The team can run the top tier at high effort, or the frontier tier that sits above the grid at low effort. They should declare it in the plan as a quality-reference cell, so it is kept apart from the cost search. The number is usually wanted once, and the probe can be skipped on a tight budget.